**Q: I've written mail automations before. What mailbox operations does a listener get in the Email Agent Demo, and what arguments do they take?**

A listener in Anthropic's Email Agent Demo acts on mail through `ListenerContext`, the object passed to its handler as `context`. It provides seven email actions:

```typescript
await context.archiveEmail(emailId);
await context.starEmail(emailId);
await context.unstarEmail(emailId);
await context.markAsRead(emailId);
await context.markAsUnread(emailId);
await context.addLabel(emailId, "label-name");
await context.removeLabel(emailId, "label-name");
```

The first five take only an email ID. The two label methods, `addLabel` and `removeLabel`, take an email ID and a label name. In the template from the demo's listener-creator skill, the ID passed to `starEmail` is `email.messageId`. Alongside these actions, the same object offers `notify` for notifications and `callAgent` for AI-powered analysis.